**We have a dedicated pool of tainted Kubernetes nodes and want the MCP tunnel pods there. Is `tolerations` all I need?**

Not if you want the pods to stay on that pool. The Helm chart for the Claude Enterprise MCP tunnel stack handles tainted nodes with two values in `values.yaml`. Set `tolerations` so that the pods can run on the tainted nodes. Then set `nodeSelector` as well, which is the value that keeps the pods on those nodes.

If the install is already running, apply the change after you edit the file. You can read all of the chart's values by running `helm show values` with the chart address.